A dashboard's detail table in Anthropic's build-dashboard skill (data plugin, anthropics/knowledge-work-plugins) is generated from column definitions. The `field` names the row property to read, the `label` supplies the header text, and an optional `format` routes the cell through the formatting helper as `formatValue(row[col.field], col.format)`. The markup is assembled as a string and then written into the container element; these are its first and last steps:

```javascript
let html = '<table class="data-table">';
container.innerHTML = html;
```

The function that does this for the sortable table is `renderTable(containerId, data, columns)`.